Step 2.5 of the tres-rollup-rules skill, in the TRES Finance plugin for Claude Code, is a mandatory quality gate for candidate rollup rules, the rules that consolidate repetitive sub-transactions. In this step Claude invokes the `tres-rollup-review` skill once, through the Skill tool. The call loads the review checks into Claude's own context. It does not start a separate agent and it takes no arguments, since the candidate rules from discovery are already in that context.